After a merger, a hardware-store chain owns four systems that call Claude: a C# point-of-sale add-on, a Go delivery router, a Java supplier portal and a PHP storefront. One shared logging rule asks each to record the call's identifier and the workspace behind it.

In these four Anthropic SDKs, a successful call's request ID comes through a raw-response accessor. The same accessor reads other headers, including `anthropic-organization-id` and `anthropic-workspace-id`. When the Claude API returns an error response, the ID is on the SDK error.

| SDK | Raw-response accessor | ID on an error |
| --- | --- | --- |
| C# | `WithRawResponse` | `RequestID` |
| Go | `option.WithResponseInto()` | `RequestID` |
| Java | `.withRawResponse()` | `requestId()` |
| PHP | `->raw` | `getRequestID()` |

The Python, TypeScript and Rust SDKs differ, because they expose the request ID on top-level response objects.